**Surviving a reload in the middle of an answer**

A client that attaches to a Claude Managed Agents event stream gets only the tail: nothing is replayed, and streaming previews are never stored. To recover after a reload mid-answer, the client therefore has to fetch the event log again before every connection. The road trip planner quickstart in anthropics/claude-quickstarts does exactly this. Reconnecting is the browser's job, and it holds a single EventSource on the `/api/stream` route, a thin SSE proxy that leaves the API key server-side.